A travel-itinerary app had a bug that rewrote earlier messages. To keep saved trips working, the team flagged affected conversations so the Claude API would discard invalid reasoning instead of failing. The bug is fixed, and they want the flag gone.

The flag is `thinking.block_binding.prefix_mismatch_behavior` set to `"drop_block"`, sent with the beta header `thinking-binding-controls-2026-08-01`. Fixing the code isn't sufficient, because a saved conversation still holds the change.

To stop sending `"drop_block"`, they remove the blocks it drops from the history. Each response's `input_transformations` array lists those blocks. The thinking produced since stays in place. If nothing else has changed, the conversation then passes with `"error"`:

```json
{
  "thinking": {
    "type": "adaptive",
    "block_binding": {
      "prefix_mismatch_behavior": "error"
    }
  }
}
```